Tomás builds a data tool for a school district. While parsing results from code execution, he meets a small object that points to a file, and he wants to know how to recognize it and what it carries.

The Claude beta Messages API defines this shape twice, as `BetaCodeExecutionOutputBlock` and as its param counterpart `BetaCodeExecutionOutputBlockParam`. Both have the same two fields: `type`, with the value `"code_execution_output"`, and `file_id`, a string. On `BetaCodeExecutionOutputBlock`, `type` also lists `code_execution_output` as its default.

With a placeholder for the identifier, the object looks like this:

```json
{
  "type": "code_execution_output",
  "file_id": "<file id>"
}
```

Tomás can match on the `type` string and then read `file_id`. The similarly named `BetaBashCodeExecutionOutputBlock` uses a different value, `"bash_code_execution_output"`, so his check compares the whole string.